**I'm new to using AI in finance. If AI is doing part of the work in BlackLine, how would we keep an eye on it?**

BlackLine addresses this under the heading "Govern AI with confidence" in its Claude Marketplace listing. The listing says teams can maintain visibility, oversight and control over AI-driven activities. Two mechanisms are credited: governance built into the platform, and human-in-the-loop processes, which keep people involved in work that AI performs. According to BlackLine, these support trust and accountability. The platform itself is an agentic finance and accounting product powered by Verity AI and Claude.